# Worked example: one quote attempt in desk_agent

`desk_agent` is the eval behind the latency cookbook in anthropics/claude-cookbooks: a desk assistant handling auto claims for Acme Insurance, an invented insurer whose people, shops, claims and policies are all made up. In each attempt an adjuster hands over one task about one claim, and the assistant must finish by calling that task's recorder tool. Suppose the task is a quote.

The loop opens with `first_turn(item, prefetch=True)`. Because `prefetch` is on and this is a quote, the first message includes the claim record and page 1 of the estimate. The assistant follows the policy manual in its system prompt and makes lookups, each answered by `call_tool`. If one call has bad arguments, the returned string begins `"ERROR: "`.

Next, suppose the assistant replies with text and no tool call. The loop sends `NUDGE_MESSAGE`, which it does only once; another such turn would end the attempt with no answer. The attempt has at most 16 model calls (`TURN_CAP`), and the tool results of the last turn before that cap all carry `TURN_CAP_MESSAGE`. The latency notebook also scores a refusal, or a reply cut off at `max_tokens`, as wrong.

When the assistant calls a recorder, the first recorder call of that turn is passed on for grading:

```python
recorded = {"name": name, "args": args}
result = grade(item, recorded)
```

For a quote, `correct` requires the right verdict and an amount within 50 cents of the key, after harmless differences of form are removed; `amount_ok` is one diagnostic key returned. Had the attempt ended unanswered, `recorded` would be `None` and the task wrong, as it would be with the wrong recorder. Letters are held to the right template, "Pay After Acceptance" entry and filled-in wording, and pre-screens to exact prior claims and score.